**The model requirement on compaction requests is cumulative**

The model requirement for kept thinking says that a compaction request must run on a Claude model with preserved thinking, meaning one that checks earlier thinking against its conversation. It applies to every compaction request made since a given thinking block was produced, so a correct latest request is not enough. Compactions that happened before the block existed are not counted against it. A simple way to comply is to send each compaction request to the model the conversation already uses, such as `claude-opus-5-6`. This applies to Claude API compaction in beta (`compact-2026-09-04`).